`anthropic.BetaEnvironmentDeleteParams{}` is the empty params value that completes a call to `client.Beta.Environments.Delete` in the Anthropic Go SDK. That call deletes a Claude Managed Agents environment (beta), identified by its ID. One condition applies: no session may reference the environment. Sessions refer to an environment through the `EnvironmentID` they were created with.

```go
_, err = client.Beta.Environments.Delete(ctx, environment.ID, anthropic.BetaEnvironmentDeleteParams{})
if err != nil {
    panic(err)
}
```